**Planning failure tests for a streaming tool agent in TypeScript. Is "bad tool input" one scenario or several?**

Plan for two, because the streaming beta tool runner in the Claude TypeScript SDK (`client.beta.messages.toolRunner` with `stream: true`) handles them on separate paths.

The first is input that parses but has the wrong shape, for instance `{}` when `location` is required. For a `betaZodTool` tool, Zod validation catches it and `run` isn't called. A `betaTool()` JSON Schema tool has no such check, so its `run` must validate.

The second is JSON that can't be parsed at all. That rejects the `for await` loop, so your test should expect a thrown error, which your code catches before re-issuing the turn on a new runner built from `runner.params`.

Input truncated mid-stream can pass validation too, so also check each turn's `stop_reason`.